**Which rate card should I use to estimate review costs?**

*Building a spreadsheet for risk detection on self-hosted Claude Managed Agents. I need per-model rates but don't know which row to pull.*

Pull the row for Claude Haiku 5.5. That is the model that risk detection calls for each review in self-hosted Claude Managed Agents. Its rates on the Claude API are listed under Model pricing. Keep in mind who actually charges you: the calls go through your server's inference provider, and that provider sends the bill. For the volume side of the spreadsheet, the first check reviews sessions from the last 28 days, and each daily check afterward reviews the sessions that are new or changed since the last check.